Developers writing a custom channel for Claude Code, an MCP server that delivers outside events to Claude, can choose among Deno, Node and Bun, since what matters is that the runtime is Node.js-compatible. Beyond the runtime, one package is strictly required: the MCP SDK, published as `@modelcontextprotocol/sdk`. The channels feature is still a research preview and has to be turned on explicitly in Team and Enterprise organizations.